Buyers at a furniture importer use Claude's browser side panel all day, but the developer's export, filtered to `claude_in_chrome`, finds only a handful of conversations.

Claude in Chrome, the extension behind that panel, produces three kinds of conversation, and a Claude Enterprise organization can have more than one. The Compliance API serves each differently:

* **Local sessions** ran on the user's machine, in the classic side panel or from a scheduled shortcut (a saved prompt run on a schedule). The local session endpoints (`/v1/compliance/apps/sessions/local`) return them with `product_surface` `claude_in_chrome`.
* **Remote sessions** ran in the side panel as Cowork in the cloud. The remote session endpoints return them as `cowork_remote`.
* **Chats** ran in the side panel in the unified Claude experience and come from the chat endpoints.

The current filter sees only the first kind, so export all three.